The `pre-meeting` skill in Anthropic's Claude for Financial Advisors plugin counts a vetted research platform among its allowed data sources, with limits on how it is used. A research piece is read through that provider's own tools and never by fetching its `source_url`. A search never carries a client's name, account, holding or anything else that identifies the client. When no vetted provider is connected, a market topic appears in the prep as a plain-English discussion point that cites no outside source.